Zero data retention (ZDR) status for the browser use tool is "Eligible," with one qualification: restrictions apply to Covered Models. The tool lets Claude work with webpages in a browser your application runs. Screenshots, page text, and tab state that you return to Claude become part of your API request content. That content follows the standard retention policy, or your ZDR arrangement if you have one, subject to the Covered Models restrictions.